**Deciding which hardening steps are a judgment call**

A team working through Anthropic's security recommendations for Claude Managed Agents (beta) will find two steps left to its own discretion. One limits where requests may originate, at the risk of locking out a missed address: that is the organization's IP allowlist. The other has a scheduled job of your own read through the events of sessions once they have gone idle or terminated: that is the offline review. Both are marked optional.